Jonas, a QA tester, tries to nudge a silent agent with another message, and the API rejects it, saying that it is still waiting for answers to earlier events. He wonders whether waiting longer will clear it.

It won't. In the `openshell/` self-hosted sandbox demo of anthropics/claude-quickstarts, the host polls a work queue and hands each work item to `on-work.sh`, which runs the worker in an NVIDIA OpenShell sandbox. When `on-work.sh` exits non-zero on a session's work item, nothing answers the agent's tool call, and nothing retries it. From then on, `ant beta:sessions:events send` returns 400 for a `user.message`:

```
waiting on responses to events [...]
```

Jonas reads what `on-work.sh` logged, fixes that problem, and then creates a new session instead of sending more messages to the old one.